**The definition of `list_calendar_events`, field by field (Claude API, Python)**

`list_calendar_events`, from Anthropic's tool-using agent tutorial, accepts one required parameter: `date`, a `string` with format `date`. Its description reads "List all calendar events on a given date."

```python
{
    "name": "list_calendar_events",
    "description": "List all calendar events on a given date.",
    "input_schema": {
        "type": "object",
        "properties": {"date": {"type": "string", "format": "date"}},
        "required": ["date"],
    },
}
```

The definition shares the `tools` array with `create_calendar_event`, which lets Claude check the existing schedule before creating something new.